**Case study: stopping a refusal retry from repeating server tool work**

A research assistant built on the Claude Messages API in Python had its own retry code. After a refusal from `claude-opus-5-5`, it resent the original messages to `claude-opus-4-8`. The partial answer was thrown away, and server tools that had already run could execute and be billed a second time.

The team wanted the second model to finish the answer instead of restarting it, which is one of the cases that fallback credit (beta `fallback-credit-2026-07-01`, sent on both requests) is meant for. Custom retry code and long cached prompts are the other two.

The fix hinges on `stop_details.fallback_has_prefill_claim`. When it is `true`, the refused `content` goes at the end of `messages` as one assistant message, and the retry carries the refusal's token. The fallback model then continues the text, and completed server tools are not run again.

The content needs two cleanups, in order: remove tool calls that have no result, then strip trailing whitespace.

```python
def continuation(content):
    blocks = [block for block in content if block.type != "tool_use"]
    if blocks and blocks[-1].type == "text":
        blocks[-1] = blocks[-1].model_copy(update={"text": blocks[-1].text.rstrip()})
    return {"role": "assistant", "content": blocks}


details = response.stop_details
if details and details.type == "refusal":
    token = details.fallback_credit_token
    if details.fallback_has_prefill_claim:
        messages = [*messages, continuation(response.content)]
    response = client.beta.messages.create(
        model="claude-opus-4-8",
        max_tokens=1024,
        cache_control={"type": "ephemeral"},
        messages=messages,
        fallback_credit_token=token or anthropic.omit,
        betas=["fallback-credit-2026-07-01"],
    )
```

Here `response` starts as the refused reply. One exposure remains after the change. Certain refusals come back with no token in `stop_details`, and a retry sent without one can still run server tools again and add their cost to the bill.